**An old task that won't reopen**

Hannah maintains an open-source library. She tries to reopen a long-stopped Claude Code background session that once audited her dependencies, and Claude Code refuses, saying there is nothing to resume.

Transcript cleanup has removed that session's saved conversation. The row remains in agent view, the research-preview screen opened with `claude agents`, but Claude Code won't open it. Two shell commands deal with the leftover row, each taking the session's ID:

```bash
claude rm <id>
claude respawn <id>
```

`claude rm <id>` deletes the row, unless Claude Code refuses the removal. `claude respawn <id>` runs the session's original prompt again. Hannah wants a new audit, so she respawns the session. If she only wanted a tidier list, she would remove it.